A tutor who works with students from second grade through middle school wants to know which version of each problem type tends to trip students up.

The math reference of Anthropic's `k12-lesson-plan-creation` skill gives examples of the "structurally hardest case" of a standard, which it defines as the one students most often get wrong:

- K–2 story problems: start-unknown
- Decimal multiplication: a product smaller than both factors
- Pythagorean theorem: the missing-leg case
- Rounding: a midpoint or just-below-boundary number
- Proportionality: a linear-but-not-proportional relationship

The list is not exhaustive; it ends with "and so on for other standards." Claude is told to treat this hardest case as one end of a span that starts at the baseline case every student must clear, and to cover each case with a required problem or the exit ticket.